**Questions and Answers: Screen Failures in the NIH-FDA Protocol Template**

*Where does this guidance appear?*
It is Section 5.4 Screen Failures of the NIH-FDA template for Phase 2 and 3 trials run under an Investigational New Drug (IND) or Investigational Device Exemption (IDE) application. Anthropic's anthropics/healthcare repository includes the template as `assets/FDA-Clinical-Protocol-Template.md` in its clinical-trial-protocol skill. Within "5 Study Population", 5.4 follows 5.2 Exclusion Criteria and 5.3 Lifestyle Considerations.

*Who counts as a screen failure?*
A screen failure is a participant who has consented to the trial but does not meet one or more required criteria during the screening procedures. The example text describes such people as those "who consent to participate in the clinical trial but are not subsequently randomly assigned to the study intervention or entered in the study."

*What must the protocol say about them?*
It indicates how screen failures will be handled, including, when applicable, the conditions and criteria under which re-screening is acceptable.

*What information is kept?*
According to the customizable example text, a minimal set is required: demography, screen failure details, eligibility criteria and any serious adverse event (SAE).

*Why keep data on people who never entered the study?*
The example text gives three reasons. The data ensure transparent reporting of screen failure participants, meet the publishing requirements of the Consolidated Standards of Reporting Trials (CONSORT), and allow responses to queries from regulatory authorities.

*Can someone be screened again?*
Under the example wording, a person who failed because of a modifiable factor, which the protocol writer specifies, may be rescreened. That person should be assigned the same participant number as for the initial screening.